`meetingService.getWebinarQAController()` supplies the controller for webinar Q&A on iOS in the Zoom plugin's Meeting SDK webinars reference. A question is submitted with `askQuestion`, which takes the question text and an `isAnonymous` flag. The method `getAllQuestionList()` returns the questions and is marked for a host or panelist.

```swift
let qaController = meetingService.getWebinarQAController()

qaController?.askQuestion("What is the pricing?", isAnonymous: false)

let questions = qaController?.getAllQuestionList()
```